For a museum network's IT overview page, a developer wants to show how each Claude Enterprise organization is set up: its name, roles, groups and the settings actually in force.

A Compliance Access Key with the `read:compliance_org_data` scope supplies this through Claude's Compliance API. The scope reads organization metadata (names, types, roles and groups) and the effective settings for organizations under the parent organization. It also reads an organization's Security posture, meaning the current results of most of its security controls, with the attestations the response shows.

Two planned panels need more. Listing users, or showing who belongs to a group, requires `read:compliance_user_data`. Showing who made a Security posture attestation requires both scopes together, and yields a user ID where the endpoint returns it. Scopes are immutable after creation, so the developer settles on the panels before the key is made.